**Worked example: setting up a channel for Claude Tag**

Priya's team has added Claude to its `#launch` channel in Slack. They use Claude Tag, the product in which Claude takes tasks from Slack messages and works on them in the thread. The team wants brief answers that cite where the information came from.

Priya posts this in `#launch`:

```text
@Claude remember for this channel: keep replies short, and always include a link to the source.
```

She includes the mention because `@Claude` guarantees a response. Claude may answer a message without a mention when it judges that a reply is warranted, but only the mention makes a reply certain in a channel.

Her message is a standing instruction. It saves to channel memory, where Claude keeps what it has been told to remember for that channel, and it applies to everyone's threads there. When Marco later asks Claude for the open launch items in a thread of his own, the instruction covers his request as well.

To confirm that it was saved, Priya replies in her thread:

```text
what do you remember about this channel?
```

This follow-up needs no mention. Once Claude has been mentioned in a thread, it follows the rest of that thread and may reply without being tagged again.

Over the next few days the team keeps asking for the same list of open items, and the results are what they want. That is the point at which a routine fits: once a task works, a routine has Claude run it on its own schedule, so nobody has to post the request each time.